**Stopping a scheduled task from changing email unasked**

When later runs of a scheduled Claude task use a Gmail tool with no prompt, one possible cause is an earlier answer to an approval request. The fix has three parts: open the task, put it in **Manual**, and delete any approval listed under **Always allowed**. Approval mode is set per task, so each task that uses Gmail needs **Manual** separately. The answer that grants this standing permission is **Allow for all scheduled runs**.